The alert went to Noor's inbox, but her co-administrator Felix is the one at a desk today. Their hotel group runs a housekeeping-roster agent on Claude Managed Agents, and risk detection has flagged it. Felix asks whether he needs her email to see what happened.

There are two ways in. One is the email itself, where **Review flagged agent** leads to the findings. The other is the **Risk detection** page, where selecting the risk opens them. Felix can take the second route.

Either way, the agent's findings appear grouped by session. He can expand a finding to read what Claude found, the evidence from the transcript, and the recommended fix.